**`OfUser`, `OfAssistant`, and `OfSystem` in the Claude API Go SDK v2**

`OfUser`, `OfAssistant`, and `OfSystem` are the fields of the `MessageParam` union in v2 of the Go SDK (API version `2026-10-21`). Each holds a pointer to its role's type:

| Field | Type |
| --- | --- |
| `OfUser` | `*UserMessageParam` |
| `OfAssistant` | `*AssistantMessageParam` |
| `OfSystem` | `*SystemMessageParam` |

`BetaMessageParam` is restructured in the same way. The JSON sent matches v1, except for key order in a beta system message. Messages created through `NewUserMessage`, `NewAssistantMessage`, `NewBetaUserMessage`, or the `ToParam` methods of `Message` and `BetaMessage` require no edits.